Who is contacting a client about a debt, and by what means, matters for the FDCPA (Fair Debt Collection Practices Act), and Anthropic's legal-clinic plugin includes that question in its consumer interview. The other questions establish the kind of debt or dispute, the paperwork available (contracts, statements, collection letters), whether any filing has been made against the client, and how urgent things are given answer deadlines, garnishment or a judgment. These five items are the fallback consumer list in the client-intake skill, used only where the clinic supplies no template of its own.